**Q: New to building agents on Claude. How do I tell it roughly how much to spend on the entire job instead of on one reply?**

Set a task budget. It gives the Claude API a target for a whole agent loop, meaning the full run of requests that make up the job.

`max_tokens` answers a different need. It's a hard limit on output, thinking and text together, and every request in a tool loop has its own. Setting it to 4,000 caps each request at that figure without saying anything about the loop's total. The two also differ in strictness: a task budget is a target, while `max_tokens` is a line Claude doesn't write past.